**`sandbox.autoAllowBashIfSandboxed` in Claude Code**

`sandbox.autoAllowBashIfSandboxed` is the Claude Code setting that lets Bash commands inside the sandbox run without permission prompts. Claude Code 2.1.325 (November 13, 2026) made sandboxed Bash commands go through the normal permission flow by default, so keeping the prompt-free behavior requires this value:

```
sandbox.autoAllowBashIfSandboxed: true
```

Where managed settings are what turn the sandbox on, the value belongs in the highest-ranking managed source.